A proposal to alter the transport-layer wire format or the session model of the Model Context Protocol (MCP) belongs with the Transports Working Group, which owns those topics. A plan to build general-purpose middleware or proxy infrastructure beyond the protocol's own requirements is likewise not interceptor work. Both appear on the out-of-scope list of the MCP Interceptors Working Group, in its charter dated 2026-04-21.